A job that needs more than 200K tokens of context or more than 64K tokens of output can use 17 of the 18 current recommended Claude models, up to their shared limits of 1M context tokens and 128K output tokens. Claude Opus 5.6, Claude Sonnet 5.6 and Claude Haiku 5.5 are examples, while the Claude Mythos models require a verified organization. The only current model ruled out by those sizes is Claude Haiku 4.5.